**Q: Which machines can act as the host for Claude Desktop SSH remote sessions? Linux only?**

No, three operating systems work. The host, meaning the machine that Claude Desktop connects to and runs the Claude Code engine on, can be:

* Linux on x86_64 or arm64
* macOS on x86_64 or arm64
* Windows on x64 or arm64

Claude Code's own system requirements apply to the host as well. Beyond the operating system, the host needs a shell: a POSIX shell, or PowerShell on Windows. For git features, `git` must be on the path. On a Windows host, use Microsoft's OpenSSH Server as the SSH server.